One agent can process queries while a second screens for safety issues, an approach called sectioning. Several agents can each grade a separate quality dimension in an evaluation, or, in a voting pattern, analyze identical content so that their assessments can be aggregated. Each case involves independent subtasks or several perspectives on one problem, the conditions under which Anthropic's article "Common workflow patterns for AI agents—and when to use them" suggests a parallel workflow.